**Comparing the object types of the Claude API's Compliance Settings**

The Compliance Settings reference of the Claude API defines two union types, meaning types whose value is one of several listed objects. Their names differ only by the suffix `Param`, and each has an enabled member and a disabled member.

| Union type | Member object | `type` value | Default listed |
|---|---|---|---|
| `ComplianceSettingsState` | `ComplianceSettingsStateEnabled` | `"enabled"` | `enabled` |
| `ComplianceSettingsState` | `ComplianceSettingsStateDisabled` | `"disabled"` | `disabled` |
| `ComplianceSettingsStateParam` | `ComplianceSettingsStateEnabledParam` | `"enabled"` | none |
| `ComplianceSettingsStateParam` | `ComplianceSettingsStateDisabledParam` | `"disabled"` | none |

Both unions rely on a field called `type` and on the same two strings. They differ in their defaults. In `ComplianceSettingsState`, the `type` field of each member has a default equal to its own value, so the enabled object defaults to `enabled` and the disabled object defaults to `disabled`. The two members of `ComplianceSettingsStateParam` are listed without a default.

A third type, `ComplianceAPIInUseErrorDetails`, is a single object, not a union. It is the type of the `details` field carried by the `compliance_api_in_use` error. Where the state objects hold `type`, this object holds `error_code`, with the value `"compliance_api_in_use"`:

```json
{"error_code": "compliance_api_in_use"}
```